Brainstorming with teammates and with Claude at once, on one board that everyone shares, is the purpose of a beta feature that Anthropic added to Claude in November 2026. The Claude changelog files it under Artifacts and summarizes it this way: "Brainstorm with your team and Claude on one shared board, then turn it into a doc or a deck, or take it into another tool." The feature is named Claude Whiteboards.